The counting rule for preserved thinking on the Claude API says to count new dropped thinking blocks per conversation. It applies to models that bind each thinking block to the conversation before it, such as Claude Fable 5.2 and Claude Haiku 5.5. When an application edits an earlier turn, later blocks fail the prefix check and, in `drop_block` mode, are reported in `input_transformations`. Entries per request are the wrong unit: a block that has failed once fails again on every later request that replays it.